A solo developer is building a recipe app for Android phones and already uses Claude while writing code. She still leaves the conversation every time she wants to package the app, start a virtual phone, or read what the app logged before it crashed. She wants Claude to reach those parts of the job too.

Replicant MCP is made for this. It is an Android MCP server for AI-assisted Android development, listed as a plugin in the Claude marketplace. Its listing names five jobs: it builds APKs, launches emulators, manages devices, automates UI and analyzes logs. Those match the chores she has been doing by hand, from packaging the app to reading its log output.

To get it, she opens the Replicant MCP page in the Claude marketplace at claude.com/marketplace/plugins/replicant-mcp and selects "Add to Claude".